Claude Code's default certificate trust draws on two sources: the Mozilla Certificate Authority (CA) certificates bundled with Claude Code and the certificate store of your operating system. Both are trusted without any configuration. Because the OS store is part of that default, people who connect through a TLS-inspection proxy should install the proxy's root certificate in the OS trust store.